A deposit that slips unannounced from 50% to 25% can, on a job heavy in materials, put the owner in the position of financing the customer's equipment. Because deposit terms determine cash flow, choosing a reasonable-sounding figure without checking the owner's normal practice is a mistake. Claude should look up the terms in earlier proposals and point out anything weaker than usual. Anthropic's Small Business plugin records this as "a deposit weaker than their standard," one of the entries in the proposal-builder skill's gotchas file.